A developer holding `roles/claude.user` can call Claude Models on Google Cloud (Anthropic managed) yet still be unable to open the Claude Console. Entry is governed by Google Cloud IAM, and email sign-in to the Anthropic organization is not available as an alternative. The single predefined role that permits entry is `roles/claude.admin`, granted on the project. With that role, the way in is the **Open Claude Console** button on the Google Cloud console's Claude page.